`with ExampleBrowser() as browser:` opens a provider's browser driver as a context manager in Python. `ExampleBrowser` is a placeholder for a real provider's class. With the beta browser toolset in Anthropic's Python SDK, two things belong inside that block: the `tool_runner` call and the loop over the runner's messages.

```python
from anthropic import Anthropic
from example_browser_provider import ExampleBrowser  # made-up provider

client = Anthropic()
with ExampleBrowser() as browser:
    runner = client.beta.messages.tool_runner(
        model="claude-opus-5-6",
        max_tokens=1024,
        tools=[browser],
        messages=[
            {"role": "user", "content": "Open example.com and tell me its heading."}
        ],
    )
    for message in runner:
        print(message)
```